Attaching to a Claude Code background session means entering its full conversation, either from its row in agent view (research preview) or with `claude attach <id>`. If the session's process has stopped, it has to start first. Since v2.1.208, the attach has shown the last screenful of the session's transcript during that startup. Earlier versions displayed only a `Session is starting` note.